Saving a formatting preference and later relocating it to an archive folder takes two requests against a Claude Managed Agents memory store (public beta). The first places the text at a free path and hands back the memory, so its result is kept in a variable. The second passes that memory's ID with an unoccupied destination path, since updates find their target by ID. In the Python SDK the two requests are `memories.create` and `memories.update`:

```python
mem = client.beta.memory_stores.memories.create(store.id, path="/preferences/formatting.md", content="Always use tabs, not spaces.")
client.beta.memory_stores.memories.update(mem.id, memory_store_id=store.id, path="/archive/2026_q1_formatting.md")
```